**The Intercom Plugin for Claude Code: An Overview**

The Intercom plugin is an integration listed in the Claude marketplace that links a user's Intercom workspace to Claude Code. Once connected, it gives real-time access to customer support data from the terminal. A user can search conversations, analyze support patterns, look up contacts and companies, generate customer profiles, and install the Intercom Messenger, which is Intercom's chat widget for apps.

Workspace data reaches Claude Code through Intercom's MCP server, which the plugin connects to. That access is read-only: the plugin retrieves information from the Intercom workspace and does not write to it.

The plugin's work is divided among three core skills, each a packaged capability for one kind of task. Their names are Intercom Analysis, Customer 360 and Install Messenger.

Intercom Analysis is the skill that handles questions about support data, and it activates automatically when the user asks such a question. It does three things. It retrieves conversations from the workspace, it identifies the themes that recur across them, and it produces pattern reports. Those reports come with prioritized recommendations, so the output covers both what keeps appearing in the conversations and which recommendations rank first.

The two remaining skills cover the other tasks named above. Customer 360 is the skill for customer profiles, and Install Messenger is the skill for adding the chat widget to an app.